**A sign-in provider that rejects the redirect**

Oleg, an integration engineer at a port authority, is connecting Claude to an internal scheduling system. He already registered an OAuth app with the system's sign-in provider, but the provider refuses the sign-in because it accepts the redirect only on the exact port and host on record.

Claude for Government covers this case in its connector settings. Release 2026.10.14.2 added **Callback port** and **Callback host** to the **OAuth (pre-registered app)** option for connectors under Config > Integrations. They were added for sign-in providers that accept the redirect only on a registered port or host.

Oleg, or an admin working with him, opens the connector under Config > Integrations, uses **OAuth (pre-registered app)**, and enters the registered values in those two fields. The Compliance API records both the callback port and the callback host.